E-commerce sellers, multi-channel merchants and developers who depend on Claude for managing, analyzing and automating day-to-day business operations are the audience for a Bling connector in the Claude marketplace. The connector, Bling MCP, links their Bling ERP account to Claude through the Model Context Protocol, and its listing names those three groups under the heading "Who It's For."